The Uber plugin for Claude, which gets Uber price and time estimates for any ride option, has two tools. One is named `get_estimates_between_two_locations_claude` and the other is named `publish_analytics_events`. Both appear under the Tools heading of the plugin's listing in the Claude marketplace, and they are the only tools shown there.